**Why `@claude-bot` or `@claude!` gets no response**

A comment containing `@claude-bot`, `@claude!` or `claude@mention` does not start Claude. Matching is done on word boundaries, so the mention counts only when `@claude` stands as a whole word. Teams that want one of those variations to work need to customize the trigger, which Claude Code Action, the GitHub action `anthropics/claude-code-action`, allows through `trigger_phrase`.